# How to prepare a Google Cloud project for Claude apps gateway

These steps follow Anthropic's working example (not a supported production deployment) of Claude apps gateway, the service that signs in Claude Code users and forwards their requests to Google Cloud's Agent Platform.

**1. Check the prerequisites.** Confirm that your GCP project has billing enabled, that you have run `gcloud auth login`, and that Docker is installed locally. Get access to the Claude models you need in Model Garden, and choose a TLS hostname, which is usually an internal DNS name aimed at the load balancer. For GKE, also have `kubectl` and a cluster on the gateway's VPC.

**2. Register the sign-in client.** With Google Workspace as the identity provider, create an OAuth 2.0 web-application client whose redirect URI is `https://<gateway-host>/oauth/callback`.

**3. Set the project and turn on the APIs.**

```bash
export PROJECT_ID=<your-project>
export REGION=us-east5
gcloud config set project "$PROJECT_ID"

gcloud services enable \
  aiplatform.googleapis.com \
  artifactregistry.googleapis.com \
  sqladmin.googleapis.com \
  secretmanager.googleapis.com \
  iamcredentials.googleapis.com \
  iam.googleapis.com \
  compute.googleapis.com \
  servicenetworking.googleapis.com \
  run.googleapis.com \
  container.googleapis.com
```

**4. Build and push the image.** Use the `linux-x64` glibc binary, and replace `<version>` with your tag.

```bash
gcloud artifacts repositories create claude-gateway \
  --repository-format=docker --location="$REGION"
gcloud auth configure-docker "${REGION}-docker.pkg.dev" --quiet

docker build --platform=linux/amd64 --provenance=false \
  -t "${REGION}-docker.pkg.dev/${PROJECT_ID}/claude-gateway/gateway:<version>" .
docker push "${REGION}-docker.pkg.dev/${PROJECT_ID}/claude-gateway/gateway:<version>"
```

Both build flags exist for Cloud Run. It requires linux/amd64 images, which `--platform=linux/amd64` produces. It also rejects the OCI image index that buildx can generate, and `--provenance=false` avoids that index.